**`CLAUDE_CODE_OAUTH_TOKEN` and nested `claude -p` runs**

`CLAUDE_CODE_OAUTH_TOKEN` isn't inherited by a `claude -p` run that starts inside a Claude Code hook or Bash command. This holds even when `CLAUDE_CODE_SUBPROCESS_ENV_SCRUB`, the variable that strips credentials from subprocess environments, is off, so unsetting the scrub doesn't bring the token back. When the nested run fails with `Not logged in`, set a credential such as `ANTHROPIC_API_KEY` within that hook or command.